# How to Connect and Disconnect a Work or School Account in Claude's Microsoft 365 Connector

These steps are for a work or school Microsoft account, meaning an account that your company or school gave you and that is tied to a Microsoft Entra tenant. Connecting it opens SharePoint, OneDrive, Outlook, and Teams to Claude.

## Before you start

Nobody in your organization can connect until the admin side is done.

- **In every tenant:** a Microsoft Entra Global Administrator grants a one-time, tenant-wide consent. If it is missing, you will see an error during authentication.
- **On Team and Enterprise plans, additionally:** the Owner or Primary Owner of your Claude organization enables Microsoft 365 for the organization.

## Connect

1. Find Microsoft 365 in the list and click "Add."
2. If you're asked which kind of account to use, choose "Work or school account."
3. Sign in with that account when prompted.

The connection belongs to your Claude account. After it is in place, Microsoft 365 is also usable on Claude for iOS and Claude for Android.

## Disconnect

1. Find Microsoft 365 in your connected services.
2. Click "Disconnect."

This removes Claude's access to your Microsoft 365 data. You can reconnect later without going back to your admin for reapproval, provided that the admin's consent is still active.